**New admin here. I heard that blocking telemetry also stops plugins from auto-updating in Code sessions. Where do I set that for Claude Desktop on 3P?**

That's correct: `disableNonessentialTelemetry` set to `true` is one of the keys that stop automatic plugin updates in local Code sessions of Claude Desktop on third-party (3P). How you set it depends on how you manage devices.

If a bootstrap server supplies your configuration, the key defaults to `true`, so you may have nothing to do. If you use the Enterprise Admin Console, open the **Telemetry & updates** page and turn on the **Block nonessential telemetry** switch.

Be aware that this key also ends product analytics and Claude Code's other nonessential requests to Anthropic.